**Q: I've got an Admin API key, so I figured I could use it to disable a federation rule on a workspace. Isn't that what admin keys are for?**

Not for this call. The Claude API's beta Remove Federation Rule Workspace endpoint, `DELETE /v1/organizations/federation_rules/{federation_rule_id}/workspaces/{workspace_id}`, does not accept Admin API keys. It requires an OAuth access token that carries the `org:admin` scope.

There are two ways to obtain such a token. One is to log in from the command line:

```bash
ant auth login --scope org:admin
```

The other is to get the token from a workload identity federation rule. Whichever route you take, send the token in the `Authorization: Bearer` header of the DELETE request.